Before removing an ID from a work queue because the Claude Compliance API could not find it, rule out the responses that say nothing about deletion. The request may have failed to authenticate or used a nonexistent path. The endpoints for local sessions (those on users' machines) may be unavailable. A cloud session may still be `pending`. A file or project in the new projects experience may still exist. All of these arrive as 404 Not Found, the same status returned for deleted content.